**Where context editing happens on the Claude API**

Context editing is a beta feature of the Claude API, enabled with the beta header `context-management-2025-06-27`, that removes selected content from a conversation as it grows. Its two server-side strategies are tool result clearing (`clear_tool_uses_20250919`) and thinking block clearing (`clear_thinking_20251015`). The feature is available on all supported Claude models.

The editing takes place on the server. A request arrives, the API applies the configured edits, and only then does the prompt reach Claude. The application's own record of the conversation stays complete and unmodified, and there is no need to bring it in line with the edited version.

The location of an edit also affects thinking blocks, the `thinking` content in assistant turns. On Claude models with preserved thinking, context management performed by the server never invalidates those blocks. An application that alters earlier turns itself has no such guarantee: a client-side edit can invalidate the thinking blocks in every assistant turn that comes after it.

A request can turn on tool result clearing by naming the strategy type and nothing else, which leaves every other option at its default value. In the Python SDK, with Claude Opus 5.6 (`claude-opus-5-6`):

```python
response = client.beta.messages.create(
    model="claude-opus-5-6",
    max_tokens=4096,
    messages=[{"role": "user", "content": "Search for recent developments in AI"}],
    tools=[{"type": "web_search_20250305", "name": "web_search"}],
    betas=["context-management-2025-06-27"],
    context_management={"edits": [{"type": "clear_tool_uses_20250919"}]},
)
```